**I already chose Always allow for a Microsoft 365 write tool, yet my scheduled task in Claude Desktop's Code tab doesn't honor it. Is something broken?**

That behavior is expected. In Claude Desktop 20.12914.0 or later, when a scheduled task runs in the Code tab, an approval for a write tool of the local Microsoft 365 connector covers only that run. An **Always allow** that you gave in another session doesn't count there.

Bypass permissions mode works differently: in a Code session in that mode, Claude calls the connector's write tools with no prompt. The exceptions are eleven tools that still prompt by default: the eight send tools (such as `outlook_send_mail` and `outlook_create_event`), `outlook_delete_event`, `outlook_respond_to_event`, and `outlook_set_vacation`. An administrator can force a prompt in every mode by setting a tool to `"ask"` in `toolPolicy`.